dd-meeting-prep, Anthropic's private-equity skill for diligence meetings, offers four pieces of interviewing advice. Open-ended questions come first, so that management talks before the interviewer follows up on specifics. Questions should be neutral and should not lead the witness, which rules out openings like "isn't it true that...". Notes should record body language and confidence levels as well as the answers. The meeting should always end with "What haven't we asked about that we should?"